**Worked example: planning a Verification Test**

A bicycle mechanic is working through the Next Token Prediction lesson in Claude Academy's AI Capabilities and Limitations course. Next Token Prediction is the mechanism by which generative AI writes word by word, and the lesson's Verification Test probes it in a domain the learner knows.

She selects bicycle repair, since the exercise requires a topic where the learner is expert enough to verify the output. Her list of five independently confirmable facts holds a component's product specification, a repair manual's publication date, a manufacturer's URL, a statistic and a direct quote.

For the first probe she will ask the AI to explain how gears work. Explaining a common concept, like summarizing or reformatting, matches patterns the model has seen many times. The lesson calls this the capability zone, where answers tend to be smooth, confident and largely accurate. She will still spot-check the content.

The second probe, specificity under pressure, asks for five checkable specifics about bicycle components. She will verify all five, score the fully accurate ones out of five, and note how confident any fabrication sounded.

Sampling in action is the third probe. She will paste the same request into a fresh conversation and compare both answers. As a stretch goal, she can re-run and re-score the second probe in a tool with citations enabled, such as Research mode in Claude.

The exercise builds Discernment, part of the 4D framework used by Claude Academy. Next Token Prediction is its foundation, because knowing that text was generated tells her what kind of scrutiny to apply. A closing reflection asks whether she would have caught fabrications in a domain she did not know well.